**Tool call test is green on the CA that setup added. What's the proper way to get rid of the lost one?**

For a Claude Enterprise MCP tunnel, follow the "Revoke an unused certificate" procedure. You list the certificate authority (CA) fingerprint of every install of the tunnel, stopped ones included, and an Owner compares that list with the unrevoked CAs under **Certificates**. The old CA is the one absent from your list, and the Owner revokes it.

If a proxy might still serve the old server certificate, the old fingerprint belongs on your list and isn't revoked. Any install still using a revoked CA fails requests immediately. Research preview tunnels follow this only on release 3.0.0 or later.